256 calls, 10,000 values and 65,536 characters mark the edges of the memory that guards the model's calls against early execution by a person's mod in Claude Code. Older calls fall outside it, as do values beyond an input's first 10,000 and anything sent to a held child before its latest 65,536 characters. Reloading the plugin erases the memory, the model's thinking and text do not count as calls, and a subagent's own rules are not consulted, only the session's. The README for the sec-default mod gives these limits.